An operations engineer named Sam takes over a long-running worker that sends survey answers to Claude. It gives him no view of what the client is doing, he sees no handling for shutting the client down, and the code imports constants from elsewhere although it already holds a client object. The worker uses version 0.3.5 of the Anthropic Python SDK.

Three later releases of the SDK's client match his three complaints. Version 0.3.7 (2023-07-29) added client close handlers, for when a client is closed. Version 0.3.8 (2023-08-01) added constants to client instances as well, making them reachable from the client object. Version 0.4.0 (2023-10-13) added a logging setup. Sam's 0.3.5 install, released on 2023-07-19, predates all of them. Upgrading the Anthropic Python SDK to at least 0.4.0 brings in close handlers, instance constants and logging together.